`listChanged` is the name of an optional prompt flow in the Model Context Protocol (MCP), version 2026-07-28, that keeps a client's list of prompt templates current. The client opens it by sending `subscriptions/listen` with `promptsListChanged: true`, and the server replies with `notifications/subscriptions/acknowledged`. Later, when the available prompts change, a server that declared the `listChanged` capability SHOULD send this notification:

```json
{
  "jsonrpc": "2.0",
  "method": "notifications/prompts/list_changed",
  "params": {
    "_meta": {
      "io.modelcontextprotocol/subscriptionId": "listen-1"
    }
  }
}
```

The client then calls `prompts/list` again and receives the updated prompts.